**Full curl example for the Messages API using an ant login?**

*I keep finding fragments. Could someone post one whole request to the Claude Messages API that authenticates with my `ant` CLI credentials?*

After `ant auth login`, this call sends a short message to `claude-opus-5-6`:

```bash
curl https://api.anthropic.com/v1/messages \
  -H "Authorization: Bearer $(ant auth print-credentials --access-token)" \
  -H "anthropic-version: 2026-10-21" \
  -H "content-type: application/json" \
  -d '{
    "model": "claude-opus-5-6",
    "max_tokens": 256,
    "messages": [{"role": "user", "content": "hi"}]
  }'
```

Three headers are set. `Authorization` carries the active profile's access token as a bearer token, `anthropic-version` is `2026-10-21`, and `content-type` declares a JSON body. The body names the model, sets `max_tokens` to 256, and holds a single user message with the text "hi".